**How to turn a textbook page into slides and leveled handouts in Claude Cowork**

Leveled handouts are versions of one reading that cover the same concepts at different reading levels. These steps produce a set of them, plus a slide deck, from one textbook page.

1. **Set the model picker to Opus 5.5.** With file creation, Claude returns the deck as a real .pptx file and the handouts as real .docx files.
2. **Attach the page.** A photo, a scan or a PDF all work. Skip the cropping, because Claude Opus 5.5 reads the small text and diagram labels on a full photographed or scanned spread reliably.
3. **Attach the standards or learning objectives** that the materials should map to.
4. **Write the version rules in the prompt.** State how many versions you want, what changes between them and what stays the same. For example, ask for three one-page handouts with the same concepts but different vocabulary and sentence length. Name any other files you need, such as an exit ticket, a short worksheet that checks the standard.
5. **Ask for a list of changes.** Add a line requesting what Claude changed and what it left out. The line is worth including any time Claude rewrites, simplifies or adapts something you supplied.

Claude then reads the page, including the diagram and any sidebar text, and builds the materials. Expect the slide deck, each reading handout as its own .docx file, and the exit ticket, all mapped to the standard you named. A short note comes with them, listing the vocabulary simplified at each level and anything from the page that didn't fit.

Review that list first. It shows the decisions Claude made, so you can check those instead of comparing every file against the original page.